**Who does what: the services around an always-on agent**

Anthropic's guide "Building always-on agents" (November 13, 2026) divides the job of waking an agent among a few components. The first three below make up the simplest event inbox. The fourth connects timers to it. A run is one period of the agent's work, and a session is the transcript of messages and tool calls.

**Event list.** A durable list of events, usually a database table.

**Handler.** Usually an HTTP endpoint. When a new event comes in, the handler writes it to the list and wakes the worker.

**Worker.** Usually a background service that reads from the list. It reads whatever is pending, passes those events to the agent loop, waits until the run finishes, and marks the corresponding events as done. Events that continue earlier work, such as a reply from the user, resume an existing session. Everything else starts a new one.

**Scheduler.** Usually a background service as well, needed because a timer doesn't start a run on its own. It polls the timer store at a fixed interval, and each pass has three steps:

1. Scan the store and find the timers that are due.
2. Update each timer by category. A follow-up, which is a deadline the agent set for itself, is marked as done. A schedule, which is a recurring task, gets its due time updated to the next occurrence.
3. Add an event to the inbox and wake the worker.

The scheduler can be a service built in-house or a durable execution engine. Both the handler and the scheduler end their work the same way, with an event in the inbox and a woken worker.